`recommendedCategories` is a field in the `.mcp.json` file of Anthropic's Finance & Accounting plugin that lists seven types of integration that enhance the plugin's capabilities. They are `erp-accounting` (general ledger, subledger and journal entry data), `data-warehouse` (financial queries and historical data), `spreadsheets` (workpaper generation), `analytics-bi` (dashboards and KPI data), `documents` (policies, memos and support), `email` (sending reports and requesting approvals) and `chat` (close status updates and questions).